**Q: Trying to compare Priority Tier against our other Claude traffic day by day. Where does that split live?**

In the usage endpoint of Anthropic's legacy Usage and Cost API, `/v1/organizations/usage_report/messages`. Its `service_tier` dimension can be filtered or grouped on, and Priority Tier consumption carries the value `priority`. For a side-by-side comparison, group by the dimension and pick out the `priority` results:

```bash
curl "https://api.anthropic.com/v1/organizations/usage_report/messages?\
starting_at=2025-01-01T00:00:00Z&\
ending_at=2025-01-08T00:00:00Z&\
group_by[]=service_tier&\
bucket_width=1d" \
  -H "anthropic-version: 2026-10-21" \
  -H "x-api-key: $ANTHROPIC_ADMIN_KEY"
```

The comparison will be in usage, not dollars. Priority Tier costs follow a different billing model and are not available from the cost endpoint, `/v1/organizations/cost_report`.